Zero data retention (ZDR) organizations receive `400 invalid_request_error` when they call Claude Fable 5, Claude Fable 5.1 or Claude Fable 5.2. The two newer releases, Claude Fable 5.1 and Claude Fable 5.2, are Covered Models, for which 30-day retention is required. Claude Fable 5.1 carries a narrow exception: ZDR is possible with it only when Anthropic has expressly authorized that.